**Handling fund closings in a chat**

During a fund's closing, someone may want to see the closing contacts, list the prospects, check which limited partners (LPs) have countersigned, look at what those LPs have entered so far, or send an investor an invitation to subscribe. Each of these can be requested in conversation with the Carta Investors plugin for Claude. The skill responsible is `carta-closings-companion`.